**Which login button for our Claude apps gateway in the VS Code extension? I assumed Anthropic Console, since it's a work account.**

Click **Cloud gateway**. That is the label the Claude Code VS Code extension uses on its sign-in screen for an organization's Claude apps gateway. **Anthropic Console** is a different option: it signs you in to a Claude Console account where you pay for API usage. **Claude.ai subscription** is for a Pro, Max, Ultra, Team, or Enterprise plan.

Signing in to a gateway from the chat panel needs Claude Code v2.1.316 or later and a gateway URL that is already set on your computer. After you click **Cloud gateway**, compare the URL and any certificate fingerprint with what your administrator published before you go on.